A school district's communications officer, Lucía, hears that Claude is coming to Slack and tries it straight away. The invite succeeds, but her first mention returns a notice that starts "Claude isn't on in this channel yet".

This notice comes from Claude Tag, the product that handles `@Claude` mentions in Slack channels and DMs. It shows that the app is installed and that Claude is in the channel, but the admin hasn't finished setting up Claude Tag. The fix requires that admin.

The right person is the Claude admin, whoever manages the organization's Claude account at claude.ai, who is often not the Slack administrator. Lucía sends them the notice and points them to the "Launch Claude Tag" instructions. If she doesn't know who the admin is, she asks whoever set Claude up in the workspace.